**Q: Companies mostly modernize legacy code to cut costs, don't they?**

Not in the experience of Anthropic's forward deployed engineers. Their September 2026 article "How to prepare for AI-driven code modernization projects" grants that modernizing can reduce ongoing maintenance and operational costs, but says cost reduction has not been the driving goal of most projects. In their words, "Risk reduction is often the most important modernization benefit." They advise weighing the risk of not modernizing when debating whether to go ahead. A system carrying unpatched vulnerabilities, for example, can mean a cyber breach or an outage severe enough to put the business itself at risk. An unsupported runtime, or a shrinking pool of engineers who understand the system, makes that risk worse.